After retiring an outdated pricing plugin, the Owner of a software reseller's Claude Enterprise organization hid it from everyone. A week later, a sales rep notices that Claude still seems to be using the plugin when it works in the team's Slack channel.

The Owner had set the plugin's availability, labeled **Default access** in its row menu in **Organization settings**, to **Not available**. On Team and Enterprise plans, that value means members see nothing: the plugin is hidden and can't be installed. It has one exception that explains the rep's report. A plugin that an admin added in Claude Tag can still load when Claude works in a Slack channel, even while it is **Not available**. The Owner should check whether an admin added this plugin in Claude Tag, because the availability setting alone doesn't stop it from loading there.